The prospect-intake skill in Anthropic's Claude for Financial Advisors plugin puts a confirmation step between searching and reading. Claude is to show the advisor what matched, such as file names, email subjects and the CRM record, and confirm which items are actually the prospect's before pulling any content. If a CRM search turns up more than one matching contact or opportunity, Claude must not pull from or attach to any of them until the advisor confirms the correct one. A name match alone is never enough to proceed.